A freight broker's shipment tools sit behind a gateway that already logs callers in through the `Authorization` header. The broker now wants the gateway to learn which agent is calling as well, without giving up that login.

Self-hosted Claude Managed Agents can send two things at once: a vault credential (a secret stored for the agent's use) and an agent identity token (a short-lived JWT that the server signs to name the agent). The `auth` field won't do it, since its token replaces the vault credential. Swap `auth` for `agent_token_header`:

```yaml
mcp_servers:
  - type: url
    name: shipments
    url: https://mcp-gateway.example.com/shipments
    agent_token_header:
      audience: https://mcp-gateway.example.com
```

The vault credential stays in `Authorization`, just as it does for an entry that has neither field. The token arrives in its own header, `Agent-Identity-Token`. That value has no `Bearer` prefix, so the gateway should read it as the bare token.